**Q: My understanding is that the anthropics/healthcare prior-auth skill validates all the diagnosis codes in one call and only then pulls details code by code. Do I have that right?**

Yes. The Prior Authorization Review Skill tells Claude to batch-validate every diagnosis code in a single `icd10_validate` call through the ICD-10 MCP Connector, then call `icd10_get_details` for each code, which can be done in parallel:

```python
icd10_validate(codes=[])

for code in []:
    icd10_get_details(code=code)
```

The empty lists stand in for the request's codes. The details returned include descriptions, billable status and chapter info, and they are stored for matching against policy criteria. The connector's full tool list is `icd10_validate(codes=[...])`, `icd10_get_details(code="...")` and `icd10_search_codes(...)`.